**Scope plan: three tools, one Claude Enterprise IP allowlist**

A company on Claude Enterprise wants its network systems to keep the IP allowlist current through the beta Admin API. The allowlist, when on, blocks requests from addresses that aren't in its ranges. Three tools are involved, and each needs an Enterprise Admin API key with a suitable scope (a permission attached to the key).

| Tool | Job | Scope | Reason |
| --- | --- | --- | --- |
| Address manager | Adds an office's new IP address, removes unused ranges | `write:ip_allowlist` | The only one of the three scopes that replaces the list; it also reads |
| Network dashboard | Shows the ranges for review | `read:ip_allowlist` | Reading the list is all it does |
| Organization audit tool | Reports on the list and more | `read:org_audit` | Reads the list along with other organization data |

**Who issues the keys.** The primary owner creates them in claude.ai, inside the organization whose list the tools will handle. A key reaches that organization's list and no other, so a second organization's list would need a key created in that second organization.

**Overlap with manual edits.** The API and the settings page in claude.ai (or the Claude Console, for Console organizations) work on one shared list. A range that an admin adds in settings shows up in the dashboard's read, and a range that the address manager removes disappears from settings.

**What stays manual.** None of these scopes switches the allowlist on or off, because the API has no such ability. Someone who manages the allowlist, such as an admin or owner, does that on the settings page.